Understanding how a project is structured, reading through its code and analyzing its commits are tasks that a Claude Code user can carry out across every GitHub repository accessible to them. Searching for repositories is available from Claude Code too. These abilities come from the GitHub plugin, which is listed in the Claude plugin marketplace.